An organization may notice that Anthropic's Compliance API shows local sessions from Cowork and Claude Code but none from other products its users run on their machines. One organization-level setting produces that pattern. When it is enabled, local sessions from every product besides those two are not included in the Compliance API. The setting is HIPAA readiness.